**Severity norms in the On-Call Kit's ONCALL.md**

`templates/ONCALL.md`, the standing policy template in Anthropic's On-Call Kit (GitHub repository anthropics/oncall-kit), defines three severity norms. **Page** applies at any hour and **Business-hours ping** sits below it; each carries a `{{definition}}` placeholder that the team fills in. **Morning log line** covers everything else. A separate "Deploy windows" slot records how to check whether a deploy is in progress. The team names the method there: the `deploys` capability binding (one of the mappings from a capability to a connected tool), a channel, or a calendar.